**Q: During our EFS bucket move I only plan to change where Sealed Safety Data goes. Will Transcripts and Safety Cases need anything from me?**

Yes, if the workspace sends them to the old bucket as well. Enterprise Frontier Safeguards (EFS, in beta) has a separate setting for them, and it has to be moved along with the first when you change Amazon S3 buckets.

In the Claude Console, select the new bucket under **Safety Case and Transcript storage** as well as under **Sealed Safety Data storage**, and then save.

With the Admin API, look at `transcripts_storage`. When it names the old bucket, set it to the new bucket's ID in the same attach request.

Before changing the bucket, respond to the workspace's open Safety Cases and wait until they close.